**Q: We already have a Search Console bulk export authorized, and it's large. Am I right that the GSC Optimizer plugin for Claude can audit it for missing exports?**

You are right. The relevant skill is `gsc-api-bulk-export-contract`, part of the GSC (Search Console) Optimizer - Automations.app plugin listed in the Claude marketplace. The listing describes it as auditing a Google Search Console bulk-export dataset that is already authorized, which matches your situation. Missing exports are one of four things the audit covers; the other three are the dataset's daily partitions, its table grain and cost-safe query planning. Large exports are also among the skill's stated uses. Note the condition in the description: the audit is of a dataset for which authorization is already in place.